**Working upload code returns 400 after a move to self-hosting**

A recipe app sends photos of handwritten recipe cards to an agent. The upload code worked against the hosted service, but after the team pointed it at its own self-hosted Claude Managed Agents server, which has a file store configured, every file request comes back as a `400` error.

The Files API is in preview on self-hosted servers and needs one addition. Uploads are made the same way as on the hosted service, with the `self-hosted-files-2026-12-09` beta added. The server answers `400` to any request lacking it that uploads, lists, reads, downloads, or uses a file, so the message that shows a card photo to the agent by ID needs it too. A list call in the Python SDK looks like this:

```python
betas = ["managed-agents-2026-04-01", "self-hosted-files-2026-12-09"]
files = client.beta.files.list(scope_id=session_id, betas=betas)
```